**`StructuredMessage` at the end of a Java stream**

`StructuredMessage` is the type that automatically deserializes a Claude structured outputs response into the developer's Java class. When streaming with the Claude Java SDK, reaching it takes two stages. First, `MessageAccumulator` collects the JSON strings as stream events arrive, because the full response must be accumulated before deserialization. Second, `MessageAccumulator.message(Class<T>)` converts the accumulated `Message` into the `StructuredMessage`. The class argument is the response class, such as `BookList.class` for `static class BookList { public List<String> books; }`.